Before an agentic modernization can run, Claude needs a dedicated remote host from which it can reach the codebase and other relevant material. The project also needs enough test capacity for its certificate, the conditions each change must pass, plus anything that bolsters that certificate: production data for replay, a prod-parallel setup, or production telemetry. Dependent teams have to agree on their role, such as signing off on the certificate or reviewing changes, and reserve reviewer time. These items appear in Step 4 of Anthropic's "How to prepare for AI-driven code modernization projects."